Anthropic's deployment guide for the legal industry addresses technology leaders as well as lawyers. It answers the questions that CIOs (chief information officers) and IT leaders ask on five topics: hosting, retention, privilege protection, SSO (single sign-on), and audit. The guide was introduced in Anthropic's May 15, 2026 article "Deploying Claude across the legal industry."